**Q: So the runs with my skill and the comparison runs get launched together, not one batch after the other?**

Correct. Step 1 of the evaluation process in the skill-creator skill (`anthropics/claude-plugins-official`, from Anthropic) has Claude spawn two subagents per test case in the same turn: one with the skill, and one baseline for comparison. Claude is told not to come back for baselines later, so that everything finishes around the same time.

The with-skill subagent receives the skill path, task prompt, any input files and the outputs to save:

```
Execute this task:
- Skill path: <path-to-skill>
- Task: <eval prompt>
- Input files: <eval files if any, or "none">
- Save outputs to: <workspace>/iteration-<N>/eval-<ID>/with_skill/outputs/
- Outputs to save: <what the user cares about — e.g., "the .docx file", "the final CSV">
```